At the end of each feature, Marcus asks Claude Code to check git status, stage his files and commit, then approves three separate prompts. He would like one command that does all of it without the interruptions.

A skill with Bash patterns in `allowed-tools` does this. The patterns sit on one line, separated by spaces:

```yaml
---
name: commit
description: Stage and commit the current changes
disable-model-invocation: true
allowed-tools: Bash(git add *) Bash(git commit *) Bash(git status *)
---
```

Typing `/commit` now lets Claude run those git commands without per-use approval. `disable-model-invocation: true` stops Claude from starting the skill on its own. The pre-approval clears in the main conversation once Marcus sends a message after that turn ends, and in auto mode the classifier can still block a listed command.